A logistics routing service written in Go keeps one tracing pipeline for general traffic and a second for AI work. Its Claude request records land in the general one, and the developer wants them in the second.

In OpenTelemetry, a tracer provider creates spans (trace records of operations) and passes them to an exporter. By default the Anthropic SDK uses the provider that the application registered. The `tracer_provider` option chooses a different one to receive the SDK's spans, and it is set in code. In the Go SDK she uses `option.WithTracerProvider()` with the AI pipeline's provider.

The Python equivalent, where `provider` is the chosen tracer provider:

```python
client = Anthropic(open_telemetry={"tracer_provider": provider})
```

TypeScript, Java and PHP use `tracerProvider`, C# uses `AddSource("com.anthropic.sdk.csharp*")`, and Rust uses `OpenTelemetry::tracer_provider()`.